Vladislav Tankov, CTO at JetBrains, said in an August 2026 interview with Anthropic that he had been with the company for 10 years and that JetBrains was among the very first customers of large language model (LLM) providers. Over the preceding year, he said, the company had gone from having AI skeptics among its customers and its own staff to seeing that AI is here to stay. In his words, "Literally every skeptic in the company has changed."